# Worked example: turning API conventions into a Claude Code skill

A backend team wants Claude Code to follow the same rules whenever it writes an endpoint. The rules are knowledge to apply, not a procedure to run, so they are reference content: the type of skill content that covers conventions, patterns, style guides and domain knowledge. The team writes this `SKILL.md`:

```yaml
---
name: api-conventions
description: API design patterns for this codebase
---

When writing API endpoints:
- Use RESTful naming conventions
- Return consistent error formats
- Include request validation
```

**The frontmatter.** The YAML block between the `---` markers sets only `name` and `description`. Neither is required, since every frontmatter field is optional. The `description` is the single recommended field, because it lets Claude know when to use the skill.

**How it runs.** Reference content runs inline. Claude can therefore combine the three conventions with whatever the conversation already contains, such as the endpoint under discussion.

**Why the body is so short.** A first draft might have explained the history of each rule over several paragraphs. That text would be paid for repeatedly: after a skill loads, its content remains in context from turn to turn, so each line is a recurring token cost. The final version states what to do and leaves out the narration of how or why. The conciseness test that applies to CLAUDE.md content applies equally to a skill body.